**Q: Isn't BM25 just another name for TF-IDF? I saw it in the Claude Cookbook's retrieval example.**

They aren't the same. BM25 is a probabilistic function for ranking results by keyword relevance, and it improves on TF-IDF by accounting for two things: document length and term saturation. It's widely used in production search engines, including Elasticsearch. The Claude Cookbook contextual retrieval guide (September 13, 2024) uses BM25 as the keyword half of its hybrid search, alongside semantic search over embeddings. In that pairing, BM25 is the part that finds specific terms such as function names, and the guide's code runs it through Elasticsearch.